**A feedback box with no size limit**

Writers use a manuscript feedback site to get comments on a scene, but nothing stops them from submitting an entire novel. The developer's guard is a character limit picked by guesswork, and occasional huge submissions still produce outsized Claude API charges.

Use the token-counting endpoint as an ingestion gate, a check that runs before the text reaches the model. Count the submission's tokens first, then decide what happens to anything oversize:

- truncate it,
- summarize it, or
- route it to the Files API instead of inlining it.

The decision then rests on tokens, the unit that input is billed in. This applies to any unbounded user-supplied input. One restriction matters when building the check: the token-counting endpoint rejects server tools, so it cannot count a request that includes them.